Out of habit, a hotel group's developer types `docker compose start` to bring back the sandboxes for the housekeeping-roster agents. He has just restored the database and set `CMA_SANDBOX_WORKSPACE_KEEP` to `0` so that idle sessions keep `/workspace`.

That command keeps the old value. After a self-hosted Claude Managed Agents restore, he starts his workers, then runs this from the terminal he used to start the servers:

```
docker compose up --build -d
```

The Kubernetes equivalent, where the value is `dispatcher.retentionDays`, is `helm upgrade` on each release of the sandbox chart, which starts its dispatcher. If the command stops on a conflict over `.spec.replicas` alone, it is run again with `--force-conflicts`. The dispatcher shouldn't be scaled up first, and `helm rollback` shouldn't be used, because it can raise the value again.